**Using Claude Code in PyCharm, GoLand, WebStorm and related IDEs**

A developer who works in GoLand, PhpStorm, WebStorm, Android Studio, PyCharm or IntelliJ IDEA may want Claude Code to show edits as diffs inside the editor and to know which code is currently selected. One dedicated plugin supplies both abilities: the Claude Code plugin for JetBrains IDEs. Those six products are named examples, since support covers most of the JetBrains family, though not necessarily every IDE in it.